A conference-ticketing platform used a Claude agent for one season's schedule questions. The event is over, and the developer has been marking finished agents by keeping a list of "old" IDs in a code comment. He wants to retire this one on the platform and note the date in his admin log.

Claude Managed Agents (beta) provides an archive call. In the PHP SDK (1.0.0 or later), it takes the agent ID:

```php
$archived = $client->beta->agents->archive($agent->id);
echo "Archived at: {$archived->archivedAt->format(DateTimeInterface::ATOM)}\n";
```

The returned object has an `archivedAt` date, which can be formatted with `->format(DateTimeInterface::ATOM)`. The developer passes the ID that he stored when the agent was first created with `$client->beta->agents->create()`, then writes the formatted `archivedAt` value to his log in place of the comment.